Between two meetings, a product manager named Tomás has a fifteen-minute gap. He has reached the end of AI Fluency for Builders on Claude Academy and has been postponing the last step because he assumes it is a long exam that needs a free afternoon.

The last step is much smaller than he fears. The final quiz of AI Fluency for Builders has 8 questions, and Claude Academy lists it as taking 6 minutes. At that listed length it fits inside his gap with time to spare. Tomás can open the course quiz, answer the 8 questions, and aim for a score of 80% or higher, which is the mark that passes.